**Q: Access to Mythos is restricted, so I'm guessing Claude Mythos 5.2 comes with a markup over Claude Mythos 5. True?**

No, it costs less. Claude Mythos 5.2 is $8 USD per million input tokens, $40 USD per million output tokens and $0.20 USD per million prompt cache read tokens. Claude Mythos 5 is $10, $50 and $1 for the same three.

Take a job with 5 million input tokens, 1 million output tokens and 20 million tokens read from the prompt cache. On Claude Mythos 5 that comes to $50 + $50 + $20 = $120. On Claude Mythos 5.2 the same token counts come to $40 + $40 + $4 = $84. Cache read prices differ by model, so don't apply these to other models.